**When a Claude Code skill's description is absent from context**

A skill's description normally sits in context in Claude Code so that Claude knows the skill is available. That holds for a skill with default frontmatter, and it holds for one restricted to Claude through `user-invocable: false`. In both of those cases, and in the exception too, the complete skill content arrives when the skill is invoked. The exception, where the description is left out of context, is a skill whose frontmatter sets `disable-model-invocation: true`, which bars Claude from invoking it on its own.